Site reliability engineer Ingrid learns fastest by copying one complete example and changing the names. She wants her agent to raise alerts and needs a full template, from the decorator down to the return line.

Anthropic's agent-sdk-workshop gives one for the Agent SDK in Python:

```python
@tool(
    "send_slack_message",
    "Send a message to a Slack channel. Use for notifications and alerts. "
    "Returns confirmation, does not wait for replies.",
    {"channel": str, "message": str},
)
async def send_slack_message(args: dict) -> dict:
    channel = args.get("channel", "")
    message = args.get("message", "")

    # For the workshop: mock it. In production: call the Slack API here.
    return _text_result(
        f"[MOCK] Would have posted to #{channel}:\n{message}"
    )
```

The decorator supplies a name, a description and a schema of Python types. The async function reads each input with `args.get`, falling back to an empty string, and wraps its reply in the workshop's `_text_result` helper. This version is a mock and posts nothing. Ingrid pastes it into `02-breakouts/_shared/tool_library.py` and adapts it.